Roughly an order of magnitude in wet-lab success separates binder designs filtered with AlphaFold2 (AF2) confidence from those filtered on physics alone. Two prospective libraries showed gains of 8-fold and 30-fold, and a retrospective analysis put the gain at nearly 10-fold. Rosetta ddG still worked as a filter, although AF2's predicted aligned error (pAE) discriminated better. Watson et al. (2023) credit such filtering with one of RFdiffusion's two orders of magnitude, while the library, retrospective and ddG findings come from Bennett et al., Nature Communications 2023.